Having Claude find verification codes is a feature for the moment when a website asks for a two-step verification code partway through a browser task. Claude looks for the code in an app the user has connected, with email being one example, and enters it on the site once the user gives their OK. Anthropic described this behavior in its Claude changelog on December 18, 2026.